**Comparison: forecast-sales, plan-next-step and update-deals**

Sales Pipeline for GoHighLevel is a MakeBox plugin in the Claude plugin marketplace on claude.com. Its listing describes showing GoHighLevel deals on a board, finding stuck deals, giving each deal's next step, and moving, updating or closing deals once the user approves the exact change. Three of its skills differ clearly in what they cover and what they produce.

| Skill | What it covers | What it produces | Typical request |
|---|---|---|---|
| `forecast-sales` | Deals that may close in a period | An estimate of which may close and for how much, compared with what was won | A sales forecast |
| `plan-next-step` | One deal | The next step, with a message or task ready | What to do with a deal, how to move it forward, a deal summary |
| `update-deals` | Deal records | A change, made after approval | Move, update, close, reopen, win or lose a deal |

The first two skills differ in breadth. `forecast-sales` looks across deals for a period and bases its estimate on the values, dates and chances in the CRM. `plan-next-step` narrows to a single deal and reads everything about it before recommending an action.

`update-deals` is described in terms of edits. It moves deals to another stage, changes value, owner or close date, marks deals won or lost, and adds new deals. Every one of these actions waits for approval.